Yuki, an event planner, wants Claude to search her Discord channel for a caterer's quote posted some time ago.

There is no search available, because Discord's search API isn't exposed to bots. In the Discord plugin for Claude Code, the only lookback is the `fetch_messages` tool, which pulls recent history from a channel. Results come oldest-first and are capped at 100 messages per call.

Each line of the result includes the message ID, so the model can pass it as `reply_to` in the `reply` tool and answer that message with native threading. Messages that carry attachments are marked `+Natt`. If the caterer's quote is within the fetched history and came as a file, that marker shows which message holds it.